MP4 and M4A are two of the Zoom cloud recording file types described in the File Types Reference of the partner-built Zoom plugin for Claude, inside its Recording & Transcription guide. MP4, with the .mp4 extension, is the video recording, in active speaker or gallery view. M4A, with the .m4a extension, is the audio-only recording of the meeting.